**Leaving the next step to the lawyer**

After a regulatory feed check, the choice of what to do next belongs to the lawyer, who selects from a set of options laid out at the end. Those options begin from five defaults (draft the X, escalate, get more facts, watch and wait, something else), which are not fixed and are meant to be adapted to that run's results. The format, a next-steps decision tree, is defined under `## Outputs` in the plugin's CLAUDE.md. Ending this way is an instruction to Claude in `reg-feed-watcher`, part of the regulatory-legal plugin in Anthropic's claude-for-legal repository.